**Design note: reusing a Claude Science desktop app credential**

*Proposal under review.* An archived lab plan suggested taking the credential from one member's Claude Pro login to the Claude Science desktop app and using it in a home-built tool shared by the whole group. The app has since closed, and Claude Science is now in Claude. This note checks the proposal against the app's legal terms.

*How the app signed in.* OAuth tokens were the mechanism. The desktop app used them as its credentials to authenticate with Anthropic's servers.

*What those tokens are for.* The app's legal page sets two boundaries on OAuth authentication. It is intended exclusively for people and organizations that purchase a Claude Pro, Max, Team or Enterprise subscription plan. It is designed to support ordinary use of Claude Science and other native Anthropic applications. A home-built tool is not a native Anthropic application, so the proposal falls outside that purpose.

*Usage limits.* The plan also counted on one Pro allowance serving a group. Advertised limits for Pro and Max were based on ordinary, individual usage of the desktop app, which group use through one login is not.

*Risk.* Anthropic reserves the right to take measures to enforce the authentication restrictions, and it may act without prior notice.

*Recommendation.* Reject the proposal as written. The legal page sends questions about which authentication methods are permitted for a particular use case to Anthropic's sales team, at anthropic.com/contact-sales. Describe the tool there before choosing a credential.